**Is there a cap on how many domains I can list for an agent, and are the field names the ones I know from the Claude Messages API?**

The names are identical: `allowed_domains` and `blocked_domains` exist in both products. What changes is where you put them. With the Messages API, they go on the `web_search` or `web_fetch` tool in the request itself. With Claude Managed Agents (beta header `managed-agents-2026-04-01`), they go on the agent toolset, in the `configs` entry for each web tool.

As for size, Managed Agents accepts at most 64 domains in each list. If a list you bring over is longer than that, shorten it before placing it on the agent toolset.